**Q: I heard that new engineers at Bubble are set up with Claude Code on their very first day. Is that accurate, and does everyone there use it?**

A: The first part is accurate. According to Bubble's Claude case study, all new hires at the no-code app platform are onboarded to Claude Code, Anthropic's coding tool, on day one. As for overall use, the case study says that the majority of Bubble's engineers use it. It also reports that bringing new engineers and contractors up to speed on an unfamiliar codebase became meaningfully faster. AI Engineering Lead Zachary Tessler said, "Everyone's had Claude Code from the start, but it's hard to imagine doing it the old way now."